**From finding a mistake to shipping the fix**

A support lead named Tomás keeps hearing from customers that a setting has the wrong name somewhere in the help pages. He doesn't know which pages mention it, and there are many. His company's documentation is in Mintlify, and he asks whether Claude can only look things up or can also make the correction.

With the Mintlify connector, which is listed in the Claude marketplace and links Mintlify to Claude, the answer covers both. The listing states that Claude "can search across every page, read and edit content directly, and ship changes." For Tomás, that spans the whole job: Claude searches all pages for the old name, reads the pages where it appears, edits their content directly, and ships the changes. He can do this without leaving his conversation with Claude.